Amara manages operations at a design firm. Some of her staff's Cowork work runs in the cloud on infrastructure Anthropic manages, and she has asked a developer to pull together a list of those sessions. The developer wants to know what they are called and where to request them.

The Claude Compliance API calls them remote sessions: Cowork sessions that run in Anthropic-managed cloud environments. They are listed with this request:

```
GET /v1/compliance/apps/sessions/remote
```

The list covers the organizations that the API key may read, so the key the developer uses determines which organizations' remote sessions Amara's list includes. Remote sessions are one of two kinds under the Sessions endpoints. Local sessions are the other, and they are listed at a separate path, `GET /v1/compliance/apps/sessions/local`.